While writing a log converter for a university IT department, a developer searches an Anthropic activity record for a vendor name, a product name and a schema version, and finds no fields to copy them from. The converter maps Security posture activities from the Compliance API to Open Cybersecurity Schema Framework (OCSF) 1.6.0, an open schema for security events.

These attributes have no counterpart in the activity. Three are constants that the converter writes on every event:

```json
{
  "metadata": {
    "version": "1.6.0",
    "product": { "vendor_name": "Anthropic", "name": "Compliance API" }
  }
}
```

A fourth, `type_uid`, is calculated as `class_uid * 100 + activity_id`. Here `class_uid` identifies the OCSF event class and `activity_id` identifies the operation. An event in class `3004` (Entity Management) with `activity_id` `1` (Create) gets a `type_uid` of `300401`.